**I'm halfway through rewriting my subagent tool's description because Claude Fable 5.2 starts too many helpers. Right first move?**

Pause the rewrite and check your other instructions first. Lines that tell the model to delegate can sit in the system prompt, in skills, and in agent files, and those are the first things to review when Claude Fable 5.2 starts more subagents than your tasks need. Remove the lines you no longer need and test again. Changing the tool description comes after that review, if the model still over-delegates. Apply either kind of change in new conversations only: on Claude Fable 5.2, resuming a stored conversation after editing `system` or `tools` can fail the prefix check and return a 400 error.